`query_source` and `speed` appear on two Claude Code OpenTelemetry events: `claude_code.api_error`, logged when an API request fails, and `claude_code.api_refusal`, logged when a request returns `stop_reason: "refusal"`. `query_source` names the subsystem that issued the request. Example values are `"repl_main_thread"`, `"compact"`, and `"agent:custom"` for a user-defined subagent. `speed` has two values: `"fast"` when fast mode was active and `"normal"` otherwise.